D4, D15, D16, D19, D20, D23 and D3 are the detector IDs offered for tagging state Medicaid policy documents in the fraud-detection skill of Anthropic's healthcare plugin, which has 22 deterministic detectors in all. A document can carry one ID or several, depending on which detectors it would inform. In a `<state>.json` config, the tag goes in the `detector` field of that document's entry under `docs`.